Ama leads a two-person security team and faces a codebase far too large to review by hand. She asks a colleague whether anyone has had a model run a review lasting many hours, and what it handed back at the end. Her colleague cites an unnamed customer quoted on Anthropic's AI agents solutions page, who reported: "I had Claude Fable 5.2 run a 10–12 hour security audit. It sent out about 170 reviewer agents and came back with a write-up, fix pull requests and a policy proposal." The report covers both parts of Ama's question. On method, Claude Fable 5.2 sent out about 170 reviewer agents during the 10–12 hour run. On output, it returned three things: the write-up, pull requests containing fixes, and a proposed policy. The figures come from that one customer's audit.